# How to give another product its own context block in a Claude support prompt (Python)

Acme Insurance, the fictional company in Anthropic's Claude API support chatbot example (Python, `claude-opus-5-6`), lists three products, but only car and electric car insurance have detail blocks in `config.py`. These steps extend the pattern to the third product, two-wheeler insurance.

**1. Study the existing blocks.** Each product has a triple-quoted constant whose text sits inside `<static_context>` tags. `STATIC_CAR_INSURANCE` numbers five standard coverages: liability, collision, comprehensive, medical payments, and uninsured/underinsured motorist. It then lists three optional ones: rental car reimbursement, roadside assistance and new car replacement. `STATIC_ELECTRIC_CAR_INSURANCE` does not list the standard coverages again. It describes what comes in addition to them, including safeguarding battery systems and covering home charging equipment.

**2. Write the new constant** in the same shape, with your own product text:

```python
STATIC_TWO_WHEELER_INSURANCE = """
<static_context>
Two-Wheeler Insurance:
(product details go here)
</static_context>
"""
```

**3. Find its layer.** The task prompt has three layers: fixed company and product information, then sample conversations, then guardrails that state dos and don'ts. Product details belong to the first layer.

**4. Add it to the join.** The original example ends by merging five constants into one string with a single space between them:

```python
TASK_SPECIFIC_INSTRUCTIONS = " ".join(
    [
        STATIC_GREETINGS_AND_GENERAL,
        STATIC_CAR_INSURANCE,
        STATIC_ELECTRIC_CAR_INSURANCE,
        EXAMPLES,
        ADDITIONAL_GUARDRAILS,
    ]
)
```

Insert `STATIC_TWO_WHEELER_INSURANCE` after `STATIC_ELECTRIC_CAR_INSURANCE` and before `EXAMPLES`. A constant that is missing from this list never becomes part of `TASK_SPECIFIC_INSTRUCTIONS`.

**5. Leave `IDENTITY` out.** That string defines the assistant's role as Eva and is the system prompt. It is not one of the joined items.